**Which subagent used the most, and where does it sit?**

One session of a podcast-production service consumed more than expected. It had split transcription cleanup, show notes and clip selection among subagents, and the developer wants to compare them. She also wants to see how they relate to one another and what agent configuration each had.

In Claude Managed Agents (beta), each subagent of a multiagent session has a session thread, its own event stream, and GetThread returns one thread's record:

```http
GET /v1/sessions/{session_id}/threads/{thread_id}
anthropic-beta: managed-agents-2026-04-01
```

Five fields on that record serve her purpose: `usage`, `stats`, `status`, `parent_thread_id` and `agent`, which is a snapshot of the agent. Fetching the record for each thread lets her set them side by side. The Python and TypeScript SDKs expose the call as `client.beta.sessions.threads.retrieve` and add the beta header; raw requests also send `anthropic-version` and an API key.